An operations manager is rolling out Claude Tag in Slack for two groups: a recruiting team that will never touch code, and a small mobile engineering team. His setup checklist has a line about connecting GitHub, and he isn't sure whether that work has to be done before the recruiters can start.

It doesn't. Claude Tag needs GitHub access only when a team will hand Claude code work: branches, pull requests, review, or CI follow-up. The recruiters ask for none of that, so GitHub can be skipped for them. The mobile engineers want Claude to review pull requests and chase failing CI runs, so GitHub is worth linking for their sake. That means linking the GitHub organization once through the Claude GitHub App, then granting the mobile repositories to the engineers' channel.